**Q: Turns on our self-hosted Claude Managed Agents server are failing because the provider refuses `thinking-binding-controls-2026-08-01`. What's the fix?**

Turn off `inference.thinking_binding` (`CMA_INFERENCE__THINKING_BINDING`). That setting makes the server send this beta and the `thinking.block_binding` field.

```yaml
inference:
  thinking_binding: false
```

Do this only when turns actually fail. Some refusals don't fail the turn, because the server resends the call without the field and the beta. With the setting off, models that omit thinking text by default lose their earlier reasoning with no error.

The setting applies to `anthropic`, `bedrock`, and `gateway` with `format: anthropic-messages`. It defaults to `true`, except with `gateway`, where it defaults to `false`. Gateway users face the opposite choice: turn it on if the model gateway forwards the field and the beta.